"Claude Code in an Hour: A Developer's Intro", an on-demand Anthropic webinar, explains how Claude Code, Anthropic's tool for delegating coding work from the terminal, works under the hood. It also includes a live demo in which Claude Code tackles a real development task from beginning to end. The demo walks through exploring code, debugging, testing and shipping a commit.